"How Anthropic secures its agents" is an Anthropic piece about what follows from giving an AI agent real access. It names three things to plan for: overreach, hijacking and misuse. The piece holds that human approval alone won't catch all of them. For that reason, Anthropic begins from what it calls a harder assumption, which is that any single layer can fail.